**The leave-tracker skill in Anthropic's Employment Counsel plugin**

Anthropic's GitHub repository anthropics/claude-for-legal contains the Employment Counsel plugin, named `employment-legal`, which supports in-house employment law workflows such as hiring review, termination review and policy drafting. One of its skills, `leave-tracker`, deals with employee leaves of absence. It checks every open leave that carries a hard legal deadline and brings forward only those that call for a decision or an action.

That filtering defines the skill. Its own wording is "Not a status board — tells you what you need to do and why." In place of a status listing, the output separates leaves into two groups. A leave that requires action produces an alert with an explanation of why the action is needed. A clean leave, meaning one that requires no action, is summarized in a single line.

Three kinds of deadline are named as the reason to run it: designation, certification and exhaustion. The skill is intended for weekly use, and also for any moment when the attorney needs to know which leaves have one of those deadlines coming up.

The skill's instructions are brief. Their first step tells Claude to load the agent that shares the skill's name, the `leave-tracker` agent, and to run the full workflow.

As with everything the plugin produces, the result is a draft for attorney review and not a legal conclusion. A lawyer reviews, verifies and decides.